**Q: Is memory in Claude Managed Agents just a flag I flip on? Asking because we might move to our own sandbox later.**

It's more than a flag. Memory in Claude Managed Agents is a resource, and it has its own shape, its own scoping and its own lifecycle. Plan to learn all three before relying on it.

The later move is worth preparing for, since self-hosted sandboxes bring extra names into the picture for memory stores:

- `ANTHROPIC_WORK_SECRET`
- `memory_sync_interval`
- `memory_sync_deletions`

These three come up specifically when memory stores are used with a self-hosted sandbox, the kind declared with `config: {type: self_hosted}`. Add them to your migration checklist for when you take over hosting.